New and updated community legal skills appear in the registries that a Legal Builder Hub user watches, and the plugin checks those registries periodically. It posts notifications in line with the update preferences the user has set. There are three triggers for the check: the phrase "sync registries", the phrase "anything new", or a schedule. The part of this Claude marketplace plugin that does the checking is registry-sync.